**How to keep a database row in sync with a Claude Managed Agents session (Python)**

Many applications store one row per Claude Managed Agents session and refresh it from the session's events. The function below takes each event as a parsed JSON dictionary.

```python
STATES = {
    "session.status_running": "working",
    "session.status_idle": "awaiting input",
    "session.status_rescheduled": "rescheduling",
    "session.status_terminated": "ended",
}

def sync(row, event):
    kind = event["type"]
    if kind in STATES:
        row["state"] = STATES[kind]
    elif kind == "session.usage":
        row["usage"] = event
    elif kind == "session.error":
        row["last_error"] = event
    elif kind == "session.updated" and "budget" in event:
        row["budget"] = event["budget"]
```

1. Map the four statuses. Running means active work, and idle means the agent stopped and wants input. Rescheduled follows a retryable error, with the session ready for the orchestration system to pick up. Terminated is permanent and occurs on completion as well as on error, hence the neutral label "ended".
2. Overwrite the usage column. Every `session.usage` event is a cumulative snapshot of usage and tracked list cost, so summing them overcounts. Processing errors come separately, as `session.error`.
3. Patch settings. `session.updated` fires when at least one field changed and holds only what changed. An absent `budget` key means the budget was untouched, while `budget: null` means it was removed.
4. Expect your own events back. The stream echoes `user.message`, `user.interrupt`, `user.tool_confirmation`, `user.tool_result`, `user.custom_tool_result` and `user.define_outcome`. Do not block a row on every echo, because two never come: a confirmation for a call that closed first, and an interrupt sent during a budget pause.